The `/demand-draft` checklist in Anthropic's litigation-legal plugin covers delivery of a demand letter and what follows it. Under send mechanics, it lists executing the delivery method (certified, email or both), retaining proof of delivery such as a certified receipt, email read-receipt or courier confirmation, and sending copies per the distribution list. After sending, it calls for calendaring the compliance deadline, setting an escalation plan in case of no response, and calendaring a follow-up check-in, typically the deadline plus 2 business days.